**SSH connections fail after moving Windows devices to the built-in client**

If Claude Desktop's SSH remote sessions stop connecting on Windows after an administrator switches every host to the built-in SSH client, a leftover client path is one cause to check. A path that begins with `%LOCALAPPDATA%\` breaks SSH connections once `sshTransport` has the value `builtin`. The fix is to delete the key that holds that path, which is `sshClientPath`.